# Lab: tightening an advisor definition in four steps

In this Python exercise you configure the advisor tool, through which an executor model gets strategic guidance from an advisor model during a Claude Messages API request. The tool is in beta.

```python
client = anthropic.Anthropic()

response = client.beta.messages.create(
    model="claude-sonnet-5",
    max_tokens=16000,
    betas=["advisor-tool-2026-03-01"],
    tools=[
        {
            "type": "advisor_20260301",
            "name": "advisor",
            "model": "claude-opus-5-6",
            "max_uses": 3,
            "max_tokens": 2048,
            "caching": {"type": "ephemeral", "ttl": "5m"},
        }
    ],
    messages=[{"role": "user", "content": "Plan and write a log rotation script."}],
)
```

**Step 1: start with the first three keys only.** They form a complete definition. `type` and `name` take exactly the strings shown. `model` names the advisor, has to pair validly with the executor (`claude-sonnet-5` here), and sets the rates at which advisor calls are billed.

**Step 2: add `max_uses`.** The executor now gets three consultations per turn, not per conversation. A fourth attempt yields an `advisor_tool_result_error` whose `error_code` is `"max_uses_exceeded"`, and the executor proceeds without new advice. One exception applies: resuming a turn with a resumption token (Resumable Messages, in beta) makes the cap per request, so such a turn may go past three calls.

**Step 3: add the inner `max_tokens`.** It bounds each advisor call at 2048 tokens of thinking plus text, and the lowest permitted value is 1024. Setting it also adds `stop_reason` to advisor results of both kinds, plaintext and encrypted; without it the field is omitted.

**Step 4: add `caching`.** This enables prompt caching of the advisor's own transcript across its calls in one conversation. The `ttl` can be `"5m"` or `"1h"`. Removing the key returns to the default, `null`, with caching off.